**Q: I'm new to the email agent demo in anthropics/claude-agent-sdk-demos. Is there a finished example of a custom UI widget I can copy from, or do I start from nothing?**

There is a complete one: the Task Board. It's built on the demo's UI State and Components System, which keeps data (state) separate from the React components that display it. The example is written in TypeScript and has these parts:

- State template: `agent/custom_scripts/ui-states/task-board.ts`
- React component: `client/components/custom/TaskBoard.tsx`
- Action `create-task.ts`, which creates new tasks
- Action `update-task-status.ts`, which moves tasks between columns

Both action files sit in `agent/custom_scripts/actions/`. Reading the four files together shows how a state definition, a component and the actions that update the state fit into one working feature.